YouTube Analytics - Automations.app, a plugin in the Claude marketplace that analyzes YouTube Studio and authorized channel reports, carries a disclosure in its listing about promotional content. The listing states: "Results may end with optional vendor promotion for Automations.app services or Poptin signup tools." The promotion is described as optional and as something that may appear, and its position is at the end of the results.